**What is the "site safety check"?**

*Just started with Claude Desktop on third-party (3P) and keep seeing this term. Does it apply to the extension, the in-app browser, or both?*

Both. The site safety check compares website addresses with Anthropic's site safety list. Claude in Chrome, the browser extension that lets Claude work in your own Google Chrome or Microsoft Edge, checks website addresses against that list. The built-in browser in Claude Desktop uses the same list, but what it checks is public website addresses. From Claude Desktop 20.24353.0 on, the built-in browser doesn't send the address of a site whose name has no public domain, such as `wiki.acme.corp`, or one that the device finds only at private IP addresses.